**Q: How should I evaluate a move to a faster Claude model? My plan is to hold effort constant and compare per-call speed.**

Change that plan in two ways. First, when you suspect the model is larger than the task needs, sweep model and effort together on your eval instead of pinning effort, so you compare combinations. Second, judge by time per completed task, because a faster model doesn't automatically produce a faster task. Run the current setup beside each candidate in the same run, on the same tasks, and record quality for each.

Budget for the move itself too. Switching Claude models is a migration, so plan it as one rather than as a quick configuration edit.